**Q: I point a review agent at repos I didn't write, and some ship their own CLAUDE.md. Can I stop those files from steering the review?**

Pass an empty list to `setting_sources` in the Claude Agent SDK's `ClaudeAgentOptions`:

```python
options = ClaudeAgentOptions(
    cwd=str(repo),
    setting_sources=[],
)
```

When `cwd` is the repository under review (`repo` here), the empty list keeps that repository's `.claude/settings.json` and `CLAUDE.md` out of the session, so a repository you don't control cannot configure its own reviewer. The same setting keeps the run off the machine's filesystem settings, so a scheduled review behaves the same on your laptop and on the box that runs the cron job. The Claude Cookbook scheduled repository reviewer, a Python recipe, uses `setting_sources=[]` for both reasons.